**Code review: external key maintenance script for Google Cloud (Anthropic managed)**

The pull request adds this call to Update External Key, the Claude API's beta endpoint for editing an organization's CMEK (customer-managed encryption key) config. The config in question describes a Google Cloud key.

```bash
# TODO: also send provider_config with a new key_name
curl https://claude.googleapis.com/v1/projects/$ANTHROPIC_GOOGLE_CLOUD_PROJECT/locations/global/claudeOrganization/invoke/v1/organizations/external_keys/$EXTERNAL_KEY_ID \
    -H 'Content-Type: application/json' \
    -H 'anthropic-version: 2026-10-21' \
    -H "Authorization: Bearer $(gcloud auth application-default print-access-token)" \
    -d '{"display_name": "prod-us-key"}'
```

**URL and auth: approved.** The host, the project path and the `gcloud` access token are right for Google Cloud (Anthropic managed).

**Body: approved.** This endpoint accepts three body parameters, `display_name`, `geo` and `provider_config`, all optional and all nullable. Sending `display_name` alone is valid.

**TODO: please remove.** The PR description argues that the change is safe because no workspace references this config yet. That reasoning addresses only the general rule. `provider_config` holds the KMS provider identity and auth coordinates (a `BetaAWSExternalKeyConfig`, `BetaGCPExternalKeyConfig` or `BetaAzureExternalKeyConfigParam`, or null), and it locks once any workspace references the config. Google Cloud keys have a stricter rule on top: their provider and `key_name` cannot be changed at all, referenced or not. The planned follow-up cannot be done with this endpoint.

**Error handling: please add.** The script ignores the response. On failure, read `error.details.error_code` from the response body and report it. The two codes listed for this endpoint are `external_key_in_workspace_policy`, with HTTP status 400, and `sandbox_egress_restricted`, with HTTP status 403. General HTTP errors can come back as well, so the handler needs a fallback branch for anything else.